**More fetches than `max_uses` after resuming a turn**

*We're trying the Resumable Messages beta on Claude Platform. I set `max_uses` on the web fetch tool, resumed a turn with a resumption token, and counted more fetches in total than my limit. Bug?*

That is how the beta works. Ordinarily `max_uses` caps the number of web fetches across a single turn. When you resume a turn using a resumption token, the cap applies to each request separately instead of to the turn as a whole. The requests that make up the turn can therefore add up to more than `max_uses` calls. If you rely on `max_uses` to bound fetching, treat it as a per-request limit whenever resumption tokens are involved.